**`no such collation sequence: IDBKEY`**

`no such collation sequence: IDBKEY` is the error that `PRAGMA integrity_check` and `SELECT count(*)` return on exported IndexedDB files, according to the `verify` skill of Anthropic's claude-for-msft-365-install plugin. The skill attributes it to WebKit's custom collation and says it is not corruption: the same failure occurs on the source file that the export was made from. Completeness is verified with a different query, run on both the original and the export:

```sql
SELECT sum(length(value)) FROM Records;
```